**Once I pass `tools` to `client.messages.create`, the Claude SDK executes my functions for me, right?**

No. With `client.messages.create`, the response comes back with `stop_reason: "tool_use"`, meaning Claude has asked for a tool, and the rest is your job. Your code checks the stop reason, runs the tool, formats and appends the result, deals with errors, and sends the next request, over and over until Claude stops asking.

The SDK feature that does this work is the tool runner, which lives in the `beta` namespace (`client.beta.messages.tool_runner()` in Python). It calls the API, inspects `stop_reason`, runs the tools, appends what they return and repeats. Wrapping errors, formatting results and managing the conversation all happen inside it, so you write no loop.